Mode 4 is the part of the internal-investigation skill that drafts or updates the investigation memo. The skill belongs to the employment-legal plugin in Anthropic's claude-for-legal GitHub repository and manages internal investigations from intake through final memo. A user starts Mode 4 by saying "draft the memo" or "update the memo", or by running its slash command:

```
/employment-legal:investigation-memo
```